**Apart from cases, what kinds of records does the 8am MyCase plugin have create tools for? I'm mapping out what our staff could hand off to Claude.**

The 8am MyCase plugin for Claude, which connects to 8am's MyCase legal practice management software, lists a range of creation tools outside the case-specific ones. For clients and companies it has `create_client`, `create_client_note`, `create_company` and `create_company_note`. Custom fields are handled by `create_custom_field` and `create_custom_field_options`, and documents by `create_document` and `create_document_version`. The list also includes `create_call`, `create_event` and `create_expense`. When planning handoffs, keep in mind that Claude adds and updates records on the Advanced MyCase plan, and that each staff member's requests run under that person's existing MyCase permissions.